To keep things tidy, a developer on a used-car marketplace wants to tuck a small `Listing` class inside the Java service that calls Claude, so that sellers' descriptions come back as neat objects. The question is whether the class can live there.

It can, provided that it is marked `static`. The Claude Java SDK supports structured outputs, which make Claude's response follow a JSON schema, by deriving the schema from a class passed to `outputConfig()`. Such schema classes have two allowed forms: a top-level class, or a `static` nested class. A nested `Listing` without the keyword fits neither, so the developer adds `static` or moves the class to the top level.

```java
class ListingService {
    static class Listing {
        public String make;
        public boolean automatic;
    }

    StructuredMessageCreateParams<Listing> params(String description) {
        return MessageCreateParams.builder()
            .model(Model.CLAUDE_OPUS_5_6)
            .maxTokens(1024)
            .addUserMessage(description)
            .outputConfig(Listing.class)
            .build();
    }
}
```